Mei is a computer science student with a new laptop. She wants Claude to help with a practice cluster for a course and wonders what has to be on the machine first.

The Kubernetes MCP Server, a Claude marketplace plugin that manages a Kubernetes cluster via kubectl, lists three requirements and one optional item:

1. kubectl installed and in the PATH.
2. A valid kubeconfig file with contexts configured.
3. Access to a Kubernetes cluster configured for kubectl, for example minikube, Rancher Desktop or GKE.
4. Optional: Helm v3 installed and in the PATH.

The first three matter because the server works through kubectl and automatically connects to the current kubectl context, loading kubeconfig from `~/.kube/config` by default. Mei can use minikube as her cluster, since it is one of the named examples. Helm v3 is optional, so she can start without it.